**`max_tokens`, stop sequences and output examples**

On the Claude API, `max_tokens` acts as a backstop when the aim is to reduce the cost of long visible responses. The primary control is specifying the output shape in the prompt with an example. A stop-sequence sentinel, a marker string that ends generation when the model emits it, completes the set by allowing early exits.